**Q: Is compaction in the Claude API something I trigger, or does it happen by itself? And is "context editing" just another name for it?**

Compaction comes both ways. Threshold compaction is the automatic kind: once a conversation reaches a token threshold, the API summarizes older context inside the request. On-demand compaction, a Messages API feature, waits for your application to ask, then replaces the earlier messages with a summary that Claude writes.

Context editing, also in the Messages API, is a different mechanism. It clears selected content from the conversation history as the history grows, such as old tool results or old thinking blocks. Compaction condenses older context into a summary, whereas context editing removes chosen pieces.